One fishing-forecast company runs a Python backend and a TypeScript widget. Both raise the output budget partway through a conversation, yet only the widget loses the tide lookup from that turn.

The two SDKs' tool runners (beta), which loop over Claude's tool calls, treat a parameter change differently. In Python, `set_messages_params()` changes request parameters without taking over message history, so the assistant message and tool result are still appended automatically:

```python
for message in runner:
    runner.set_messages_params(lambda params: {**params, "max_tokens": 2048})
```

In TypeScript, `setMessagesParams()` flags state as modified. That iteration's assistant message and tool result are dropped, and the next request goes out with your state. The widget should therefore call it only on a turn it means to discard, or supply that turn's messages itself.